**Does an uploaded file attach to the agent or to the session?**

I've got a log file in the Files API and want Claude Managed Agents to analyze it. I was looking for a file option while creating the agent. C#.

**Answer.** Mount it on the session. Add a `Resources` list to the beta call `client.Beta.Sessions.Create`, containing a `BetaManagedAgentsFileResourceParams` that names the file:

```csharp
using Anthropic.Models.Beta.Sessions;

var session = await client.Beta.Sessions.Create(new()
{
    Agent = agent.ID,
    EnvironmentID = environment.ID,
    AsyncTools = new BetaManagedAgentsSessionAsyncToolsEnabledParams(),
    Resources = [new BetaManagedAgentsFileResourceParams { FileID = meta.ID }],
});
```

`meta.ID` is the ID of the log file you uploaded through the Files API, so the upload comes first. `agent` and `environment` are the existing agent and environment, which the session references by ID.